A review request sometimes ends without any agent having run. Rewording the request is the suggested fix: add more specifics, state the type of agent wanted, and name the particular concern, for instance "test coverage". This advice appears in the troubleshooting part of the README for PR Review Toolkit, a plugin of six review agents in Anthropic's `claude-plugins-official` repository.